**`skills` belongs under `container`, not in `tools`**

`skills` is a list nested inside the `container` parameter of a Claude Messages API request, and it sets which Agent Skills Claude can use. An Agent Skill is packaged expertise for a task such as building a spreadsheet. Skills are not declared in the `tools` array. That array has a different job in a Skills request: it holds the code execution tool. In the Python SDK the two arguments sit side by side:

```python
container={
    "skills": [{"type": "anthropic", "skill_id": "xlsx", "version": "latest"}]
},
tools=[{"type": "code_execution_20260521", "name": "code_execution"}],
```